**Any catches with Agent Skills on Microsoft Foundry?**

*We run Claude through Foundry, and one of our scripts pulls down the contents of a Skill version. Will everything carry over?*

That script will not. Agent Skills are stable on Microsoft Foundry, with two limits. First, they are available only on deployments hosted on Anthropic, so confirm how yours is hosted. Second, Foundry lacks support for the skill version download endpoint:

```
GET /v1/skills/{skill_id}/versions/{version}/content
```

A script that depends on this endpoint cannot be used against Foundry. Using Skills in Messages API requests, with the `container` parameter and the code execution tool, is available on an Anthropic-hosted Foundry deployment.